**Memo: proposal to build our Claude Code reporting on the Claude Code Analytics API**

**To:** Engineering leadership
**Request:** Approve a small reporting project.

**Why now.** We have been asked to justify our Claude Code adoption and to make the case for expanding it. The Claude Code Analytics API, part of the Admin API, lets us export data into executive dashboards and management reports, and it supplies the metrics for that internal case.

**Options considered.**

1. *The Analytics dashboard in the Claude Console* (`platform.claude.com/spending/claude-code`). It is basic and gives less detail than the API.
2. *The OpenTelemetry integration.* It brings complexity that the API avoids.
3. *The Claude Code Analytics API.* It gives programmatic access to daily aggregated usage metrics, from which we can build our own dashboards. This is the recommendation.

**What the report would show.** On the productivity side, it would track sessions, lines of code added, lines of code removed, and the commits and pull requests created using Claude Code. On the spending side, it would show token usage and cost for each Claude model. Those costs are estimates and will be captioned that way.

**Assumption to confirm.** The proposal holds because we use the Claude API, where this API is available. If a business unit runs on Claude Platform on AWS, its Claude Code usage is viewed on the **Usage** page in the Claude Console. If one becomes a Claude Enterprise organization, its claude.ai users' Claude Code activity is reported by the Claude Enterprise Analytics API, and that needs an Analytics API key where ours needs an Admin API key.